OpenArt is an AI video agent platform, meaning a platform whose AI agents produce video for the user. Its Claude Marketplace listing names three groups that it is built for: advertising and marketing teams, film and TV studios, and social media creators. The agents on the platform are powered by Claude.